A tester at a company that makes remote cooking classes opens a captured file and hears nothing from start to finish. She has to decide what the developer should inspect first.

For silent audio captured with the Zoom Video SDK on Windows, the Zoom plugin's raw audio capture guide names one cause: no one is speaking, or all participants are muted. The guide, which lives in Anthropic's knowledge-work-plugins repository, says to check `onUserAudioStatusChanged` for mute status. If every cook and student was muted, the silence is explained by the session itself.

The guide lists a separate problem that is worth telling apart from this one. When no audio callbacks arrive at all, the cause is that audio is not connected, and the fix is calling `sdk->getAudioHelper()->startAudio();` inside `onSessionJoin()`.